Delivery of progress updates is the first thing to verify when a Claude Fable 5.2 agent seems quiet. Progress updates are the notes the model writes between tool calls about its findings and its next move. Claude Fable 5.2 sometimes produces little user-facing text over a long run of tool calls, and it may make its first call without announcing its plan. Before anything else, confirm that the client actually receives those updates. Interactive settings are where a steady flow of them matters most.